**With several agents working in one Claude Managed Agents session, the activity is a blur to me. Does the Console separate it by thread?**

It does, in two places within the session viewer (Console sidebar, **Managed Agents** -> **Sessions**; Developers and Admins only). For multiagent sessions, the timeline minimap draws one lane per thread. For numbers, press `d` to open the Inspector side panel and select the **Threads** tab. It lists status, context size and cost for each thread, and it draws a context-size chart for the current thread. The same tab lets you switch threads, so you can spot an expensive one in the list and then move to it.